The social-ads-get-started skill is the setup step of Windsor.ai for Social Ads, a plugin in the Claude marketplace. It sets the plugin up and takes the user to a first answer. The work includes signing in to the Windsor.ai social ads MCP (Model Context Protocol) server and connecting, or reconnecting, accounts on Meta Ads, TikTok Ads, LinkedIn Ads, Pinterest Ads or Snapchat Ads.